A museum technician needs to add a new interactive display made of many connected pieces to an existing project. She wants the layout and order of work thought through before anything gets created.

The TouchDesigner plugin for Claude has a skill for this stage, td-build-planning, which plans TouchDesigner builds. Its description names four activities: scouting networks, deciding operators, allocating positions and phasing work. In her case, that means looking over the networks, choosing which operators to use, assigning where they go and splitting the job into phases.

The stated trigger is "Use before any multi-operator build." Her display involves more than one operator, so it qualifies, and the planning belongs ahead of the building. One skill still precedes it: td-general is meant to load first on any TouchDesigner task, before any other td- skill.